# Questions and answers: Zoom Events scopes for emails, exhibitors and attendee actions

These answers follow the classic OAuth scopes reference of the partner-built Zoom plugin in anthropics/knowledge-work-plugins, which reproduces Zoom's developer docs. A scope is a named permission with a set of associated APIs.

**Which scope shows whether an event's emails went out?**
`zoom_events_email:read`, described as "View emails for an event", includes List event emails sent status. Its other API is List event email types. `zoom_events_email:read:admin` has the same description and the same two APIs.

**Where are sponsor tiers found?**
They are part of exhibitor information. `zoom_events_exhibitors:read`, "View exhibitor information for an event", has three APIs: List sponsor tiers, List exhibitors and Get an exhibitor.

**Whose actions do the attendee action scopes concern?**
The descriptions refer to "attendee actions performed by host for an event/session". The host is the one performing them.

**Are events and sessions handled by different scopes?**
No. They have separate APIs inside the same scope. `zoom_events_attendee_actions:read` covers List event attendee actions and List session attendee actions. `zoom_events_attendee_actions:write` covers Update event attendee actions and Update session attendee actions. Both scopes also come with an `:admin` suffix.

**What would a view-only dashboard for these three areas use?**
A dashboard that displays email status, exhibitors and host-performed attendee actions without changing them maps to three read scopes:

```
zoom_events_email:read
zoom_events_exhibitors:read
zoom_events_attendee_actions:read
```

If the dashboard later needed to update attendee actions, the relevant APIs are listed under `zoom_events_attendee_actions:write`.